A site reliability engineer has an upgrade window on Thursday and asks whether he can bounce the sandbox gateway while agents are working. In the openshell-policy setup from `anthropics/claude-quickstarts`, restarting the NVIDIA OpenShell gateway interrupts everything.

OpenShell's Docker driver stops every sandbox when the gateway shuts down, and each Claude Managed Agents worker's connection runs through the gateway. The restart also loses the log buffer, which the audit collector records as a gap for every sandbox it was following. Shrink, the step that lists unused rules for removal, refuses any window with a gap in it.

The upgrade procedure is to stop the poller, wait for workers to go idle, restart the gateway, and then run these checks before starting the poller again:

```sh
make test
make check
make enforce-check
```